A freelance developer named Tomasz is starting a new Model Context Protocol (MCP) server that lints stylesheets. He wants it to know which project folder to examine, and an older tutorial suggests asking the client for its list of workspace directories.

That tutorial describes MCP Roots, the feature that lets clients expose filesystem locations to servers. Since protocol version `2026-07-28` it is deprecated, and new implementations SHOULD NOT adopt it. Three alternatives exist for handing directories or files to a server: tool parameters, resource URIs, and server configuration. Tomasz could have his lint tool accept the folder as a parameter, address files by resource URI, or set the directory in the server's configuration. The same three routes apply to code that already uses Roots: existing implementations SHOULD migrate to one of them.